Sometimes a refused Claude request is never retried at all, and the application ends with the refusal it started with. Two conditions have to coincide. The refusal offers no credit token, which leaves nothing to redeem, and server tools have already run, so a resend without a token would run them again. In Anthropic's recovery pattern for the fallback credit beta (header `fallback-credit-2026-07-01`), an unset `fallback_credit_token` combined with `mcp_tool_use` or `server_tool_use` content blocks yields a list of attempts with no entries.